Picking the right off value at run time lets Python code avoid the 400 error that the Claude Messages API returns for an unsupported `thinking.type`. The steps are to retrieve the model by its ID, guard on its capabilities, and test each of the two values. In this helper, `None` means neither value was found to be supported.

```python
import anthropic

client = anthropic.Anthropic()

def off_value(model_id):
    model = client.models.retrieve(model_id)
    if model.capabilities:
        types = model.capabilities.thinking.types
        if types.disabled.supported:
            return "disabled"
        if types.between_tools.supported:
            return "between_tools"
    return None

print(off_value("claude-haiku-5-5"))
```

The lookup is the Models API, called through `client.models.retrieve()` in the Anthropic Python SDK.